A research librarian supporting a deal team has gathered industry reports and company profiles, and is asked to organize them so each number can be traced to its slide.

The pitch-deck skill in Anthropic's Pitch Agent plugin (anthropics/financial-services) offers a pattern in its Content Mapping Reference. The workflow begins with an inventory of all available data: market size figures and ranges, growth rates (CAGR, the compound annual growth rate, and YoY, year over year), company names and descriptions, segment definitions, financial metrics, source citations and dates, and footnote content. Next, each template section is matched to data in a table:

```
| Template Section | Required Data | Source Location |
|---|---|---|
| [Section name] | [Data needed] | [Where to find it] |
```

Each row records what a section needs and where to find it.